During a busy thread, Nadia's team settles on a launch review for Thursday. Her habit is to write the date on a sticky note and add it to her calendar later, which she sometimes forgets.

Claude Tag can do it from the thread. Where this is available to her organization, Claude can use personal connectors, meaning the tools such as calendar, inbox, or issue tracker that Nadia set up in her own Claude account, when a request she makes in the channel needs them. She writes:

```
@Claude add Thursday's launch review to my calendar
```

Claude first shows a prompt that only she can see, asking whether to use her connectors, and it works under her name in those tools. What Claude posts back is visible to everyone in the channel, like any other reply.